**Briefing: how Canopy is meant to look, and what fills it in a demo**

*Subject.* Canopy, the full-stack project management app described in the build plan `prompts/canopy/BUILD_PLAN.md`. The plan lives in riv2025-long-horizon-coding-agent-demo, Anthropic's archived repository for the AWS re:Invent 2025 demo, which is provided as-is for reference and receives no further updates.

*Design references.* The plan points the coding agent to six sources of inspiration, each tied to one aspect of the product:

| Reference | What is borrowed | Aspect |
|---|---|---|
| JIRA | information density and workflows | functional |
| Linear | clean, modern aesthetic | visual |
| Notion | keyboard-first approach | interaction |
| Forest and nature | color palettes | color |
| GitHub Projects | simplicity | complexity management |
| Figma | collaboration feel | team features |

*Styles to avoid.* Three things are ruled out in the same list: purple gradients, "generic rounded everything", and the "AI app" look.

*Demo content.* The plan has the agent build a function that seeds the app with sample data, which it says helps during development and for demos. The required contents are these:

- Projects: 1-2 samples.
- Issues: 10-15 in each project, with varied attributes.
- Users: 3-5, for the assignee dropdown.
- Sprints: 2-3, spanning past, current and future.
- Epics: some, each linked to child issues. An epic in Canopy is a large body of work spanning multiple sprints.
- Several labels and components, plus activity log entries.